**Q: Under the hood, how does the Stagehand plugin for Claude Code know which page element to interact with?**

It gets element references from the page's accessibility tree. The Stagehand plugin uses a CLI-based `browse` command and follows what its marketplace listing calls a structured snapshot workflow, which has four steps:

1. Open a URL.
2. Capture the accessibility tree to get element references.
3. Interact with those elements.
4. Verify the results.

The capture in step 2 supplies the references that step 3 acts on. As a user you ask Claude for the web task in plain language, and the `browse` command runs underneath.